**Reading the plan before you confirm**

Before answering `yes` to Terraform while revoking Anthropic's access to an Enterprise Frontier Safeguards (beta) S3 bucket, go through the plan line by line. Anything other than `aws_iam_role` and `aws_iam_role_policy` resources means you shouldn't confirm, since the goal is to remove the roles and policies and keep your data. Warnings mentioning `-target` are normal. The plan comes from the removal command in the header of the bucket's Terraform file, run in that folder with your original region and values, after the storage destination has been deleted or your Anthropic account team has cleared it.